**Step 2b of Intake & Assessment: CPT/HCPCS Code Validation**

Step 2b belongs to the Intake & Assessment subskill of the Prior Authorization Review skill in the anthropics/healthcare repository. It tells Claude to check each CPT/HCPCS procedure code in a request against the CMS Physician Fee Schedule, fetching the page with WebFetch:

```python
for code in cpt_hcpcs_codes:
    result = WebFetch(
        url=f"https://www.cms.gov/medicare/physician-fee-schedule/search?Y=0&T=4&P=0&L={code}",
        prompt="Extract the following information: 1) Is this CPT/HCPCS code valid and currently active? 2) Short description of the procedure/service 3) Status (active/inactive/deprecated)"
    )
```

Three things are extracted and stored per code: whether it is valid and currently active, a short description of the procedure or service, and its status (active, inactive or deprecated).